`external_key_id` is the `anthropic_workspace` argument that attaches an encryption key in the Anthropic Terraform provider. When the provider block uses the Claude API, apply the `anthropic_external_key` resource on its own, validate the key, and only then set `external_key_id`. When it uses Claude Platform on AWS, declare the `anthropic_external_key` resource and set `external_key_id` on an `anthropic_workspace`; there, attaching checks the key. Grant Anthropic access to the key beforehand in both cases.